"Platform," in the context of Enterprise Frontier Safeguards (EFS) on Amazon Bedrock, means a company that serves Claude to its own customers through Bedrock. Those customers are called "end customers." The EFS offering keeps retained prompts and responses in storage that the customer controls. The steps for setting up as a platform apply only to the models that EFS covers.